**Decision Guide: Which Folder of `claude-code/` to Open**

The `claude-code/` directory of anthropics/claude-code-playground, a GitHub repository maintained by the Anthropic DevRel team, sorts Claude Code setups by kind. The right folder depends on what the reader is looking for.

**Is the question about hooks?** Open `claude-code/hooks/`, which holds hook examples for Claude Code.

**Is it about what goes into a `CLAUDE.md` file?** Open `claude-code/claude-md/`. The files there are real ones, and they come with commentary.

**Is it about `settings.json`?** Open `claude-code/settings/` for examples of that file.

**Is it about how those pieces fit together?** Open `claude-code/workflows/`. Its entries are end-to-end personal setups that combine hooks, `CLAUDE.md` files and `settings.json` settings, so they show the three elements working as one configuration instead of separately.

**Is it about changing Claude Code's behavior or interface?** Open `claude-code/mods/`. The directory's README defines mods as "plugins that change what Claude Code does or draw their own UI". Either trait fits the definition: a mod may alter what the tool does, or it may draw a user interface of its own.

Whichever folder fits, the repository's general conditions apply. It is a playground and not an official Anthropic product, its entries come with no support and no guarantee that they still work, and examples may break as Claude Code, the Claude API and the models change.